**`--proxy-authorization-file`**

The `--proxy-authorization-file <path>` flag (variable `SELF_HOSTED_RUNNER_PROXY_AUTHORIZATION_FILE`, unset by default) belongs to the Claude Code self-hosted runner, which runs cloud sessions on your hosts in the public beta of self-hosted environments on Team and Enterprise plans. For every connection to your egress proxy, the runner reads the file and uses its trimmed contents as the `Proxy-Authorization` header value. Choose it for a token that another process rotates in place. The flag requires Claude Code v2.1.238 or later and `HTTPS_PROXY` or `HTTP_PROXY`, and it can't be used alongside `--proxy-authorization-command`.

```
--proxy-authorization-file /run/proxy/authorization
```